**Worked example: which worktrees does MSApps Mac Agent Hygiene reap?**

MSApps Mac Agent Hygiene is a Claude marketplace plugin for Macs that run Claude Code agents. It ships three components: Mac Agent Hygiene, which runs on the user's computer; a skill called mac-agent-hygiene; and the /hygiene-status command. One of its jobs is reaping stale git worktrees, which are extra working directories attached to a repository.

The plugin reaps stale worktrees that are both clean and already pushed. Suppose a Mac holds three stale worktrees:

- Worktree A is clean and its work has been pushed. It meets both conditions, so it is the kind the plugin reaps.
- Worktree B has been pushed but is not clean. It misses the first condition.
- Worktree C is clean but has not been pushed. It misses the second condition.

Only worktree A fits the plugin's description. A user could first run /hygiene-status, whose snapshot includes stale worktrees alongside free space, caches and LaunchAgent state. Asking to "remove old worktrees" is one of the requests the mac-agent-hygiene skill is meant for. Because the plugin works by "Plan first, apply on confirm", the user is given a plan, and the plugin carries it out after confirmation.